**The stored connection ID changes when a refresh token is added**

A back end that upgrades an already linked customer to refresh tokens must update its database, because the code exchange (trading the one-time code for a connection) hands back a new connection ID that replaces the old one. That exchange follows a repeat approval in which the Linked billing (beta) app requests both scopes, `billing:attribution offline_access`. The customer isn't unlinked first. Before any of this, the app needs **Offline access** turned on, a setting found on its **Permissions** tab.